A destination set to **Full content** doesn't always receive prompts and responses in its Claude API OpenTelemetry spans. When spans reach the destination's OTLP endpoint without that text despite the setting, the cause might sit at the organization level: the organization may have a HIPAA or FERPA data-handling restriction with Anthropic. Check whether such a restriction applies to yours.